**An example of a multi-step task: interview notes**

*"Multi-step task" sounds abstract to me. I have a handful of interview write-ups to make sense of. What would I type, and what comes back?*

Interview notes are a good fit for the unified Claude experience, where chat and Claude Cowork are part of the same conversation. Attach your notes and ask something like: "Go through these five interview notes and pull out the top themes, with a quote for each." Claude reads all five and replies with a list of themes, and each theme is backed by a quote from the notes. You don't have to break that job into steps, because Claude works through them on its own.